AGGRESCAN (Conchillo-Solé et al., BMC Bioinformatics 2007) is a β-aggregation predictor that defines a hot spot as 5 or more consecutive residues with windowed propensity above threshold and no proline. Its window is 5 for sequences of up to 75 residues and 7 for up to 175. The binder-gauntlet thresholds reference lists it with TANGO for β-aggregation, alongside spatial aggregation propensity (SAP), the Developability Index, structure-based Aggrescan3D 2.0, and the sequence-based CamSol, Protein-Sol and NetSolP.